**In the Admin Console I set a different status line `command` for our engineering group, but their Macs still run the company-wide script. What did I miss?**

The organization's per-system programs are still in force. In the Admin Console for Claude Desktop on 3P, a group that sets only the `command` of `sessionStatusLine` keeps the organization's `platformOverrides`, the programs assigned under `win32`, `darwin` or `linux`. Devices on those systems run the organization's override and not the group's program.

To change one, also set that system's `command` in the group. For your Macs, that is the `command` under `darwin`, with a path that has no drive letter and no backslash. Do the same under `win32` or `linux` if the organization overrides those systems.